To answer questions about yield trends, a farm-management app is about to let Claude run calculations on uploaded harvest data. The company's agreement says Anthropic does not store prompts after replying, and the developer reasons that nothing changes because the endpoint is the same one as always.

The endpoint does not settle it. Legacy zero data retention (Legacy ZDR) applies to the Claude Messages and Token Counting APIs only for features that the feature eligibility table lists as eligible. A feature can use `/v1/messages` and still be marked "No" in that table, which leaves it outside the arrangement. Code execution, the feature this developer plans to add, is one of those. Before shipping, the developer should look up each feature in the request individually and treat the code execution path as not covered by Legacy ZDR.